**Inference hooks: `actor.groups` is null. That means no groups, right?**

No. In the frames that Inference hooks (available only to Claude Enterprise organizations) send to your AI security server, a user with no groups gets an empty list. A null or missing `actor.groups` says that the memberships are unknown.

Expect it on every request where `actor.id` is null, which covers a connection test and many requests from Claude Tag. It also appears when Anthropic can't look up the groups. Your server needs a default policy for this case, kept separate from the empty-list case. In Python, with `frame` as the parsed request body:

```python
groups = frame["actor"].get("groups")
if groups is None:
    case = "unknown"      # apply your default policy
elif not groups:
    case = "no groups"
else:
    case = "member"
```